Up to 200 characters of a single line, along with the tool's name, is all that Claude has for each tool when it lists what an MCP App's view offers. Anything beyond that line comes only once Claude looks up the individual tool. An opening that trails into a second line, or that depends on text further down, leaves the listing incomplete. A line such as "Add an item to the shopping list that is open in this view." stands alone, which is the requirement for the first line of an app tool's `description`.